The milk intake records of a dairy cooperative live in an old desktop program with no export feature. An engineer wants Claude Sonnet 5.5 to operate the program directly and needs a work plan for the sprint.

The computer use tool (`computer_toolset_20260801`) gives Claude screenshots plus mouse and keyboard control, and her application performs every action. Implementing it herself breaks into four steps:

1. Set up a computing environment with a display for Claude to interact with.
2. Write action handlers, one function for each action type that Claude might request.
3. Process Claude's tool calls by extracting them from each response and running them.
4. Wrap steps 2 and 3 in an agent loop that returns the results and repeats.

The Python and TypeScript SDKs also have a computer toolset class, in beta, as the suggested starting point. The tool isn't currently available in Claude Managed Agents.